**Run sheet for an eval-driven cost search on a Claude app**

This sheet is for an engineer who is lowering the cost of a Claude API app at equal-or-better quality, with an eval available to score each configuration. Fill it in from top to bottom. The positions are fixed: a step that is run later than its place corrupts or wastes the steps run in between.

**Step 0. Caching health.** Prompt caching is configuration. It is not among the levers being searched, yet the accuracy of every cost figure recorded below depends on it. Tick all three before measuring anything:

- [ ] Cache breakpoints are set.
- [ ] No dynamic content appears in the cached prefix.
- [ ] Responses show a nonzero `cache_read_input_tokens`.

**Step 1. Prompt and request audit.** Audit the existing prompt and request configuration for dated content and legacy parameters before taking any measurement that will be kept.

**Step 2. Model × effort walk.** Compare pairings of model and effort level. For each pairing, record:

- Model
- Effort level
- Eval score
- Cost
- Step 0 checks repeated after the change (yes or no)

The last line is required for every entry. Claude's prompt cache is scoped per model, so a model decision affects it. On the Messages API, the top-level effort shapes the rendered prompt, so an effort decision affects it as well. Ticking Step 0 once at the start says nothing about the state of the cache several pairings later. Treat the cost in an entry marked "no" as unverified until the three checks have been repeated for that configuration.